**How long does a Managed Agents transcript stick around, and what's the ZDR status?**

A transcript persists until you delete it. Sessions in Claude Managed Agents (beta) are stateful resources, meaning the platform keeps them, and removing a transcript is something you do yourself.

As for zero data retention (ZDR), Claude Managed Agents is not eligible. One exception exists: self-hosted Managed Agents under Legacy ZDR. Both parts of that exception apply together, so it concerns self-hosted Managed Agents specifically and Legacy ZDR specifically. Outside that case, treat Managed Agents as not eligible for ZDR, and expect old session transcripts to remain until they are deleted.